# Worked example: a small helical design through the Binder Gauntlet checks

The Binder Gauntlet skill designs and checks de novo miniprotein binders in Claude Code. It is installed from the anthropics/life-sciences repository:

```
/plugin marketplace add anthropics/life-sciences
/plugin install binder-gauntlet@life-sciences
```

Consider a hypothetical design: a small helical binder under 15 kDa, with no cysteine, no tryptophan, no tyrosine and no need for glycosylation. Suppose the machine has no HLA class II binding predictor. The skill's developability reference leads Claude to the following entries.

**Host.** All three conditions for the default are met: Cys-free, no required glycosylation and < 15 kDa. E. coli cytoplasmic expression is therefore the working assumption, and Claude adds a note if any other feature argues otherwise.

**A280.** The W count and the Y count are both zero, so absorbance at 280 nm cannot be used to quantify this protein. Claude flags it for the lab. The case is a frequent one for small helical designs. The A280 and cysteine items are among the sequence-only outputs of `scripts/sequence_profile.py`.

**Termini.** This item needs the complex model. Claude takes the first 3 and last 3 residues, computes their relative solvent-accessible surface area (SASA), and measures how close they come to any target atom. These two values feed the recommendation of a tagging or fusion terminus.

**Immunogenicity.** No scan can be run, so the item is listed under "not checked". Had a predictor such as NetMHCIIpan, IEDB consensus or MixMHC2pred been installed, and licensed where required, Claude would have scanned 15-mer peptides against a reference DRB1 panel.